A nurse with some savings sees a campaign about women and money and wonders what it wants from someone who has never invested. Bulbul Gupta, CEO and President of Pacific Community Ventures, which helped with the Sheconomy campaign, explained its goal to Anthropic in June 2026. The aim is getting people who have never seen themselves as investors, women in particular, to reimagine what the world could look like if they used the economic power they already have. Gupta said that in 2017, for the first time in U.S. history, women owned 51% of the country's assets, and that women control more and more with the $53 trillion wealth transfer from boomers to Gen X and millennials. She added that Sheconomy's founder, Janine, runs a national network called Invest for Better.